**Q: How is a candidate cause supposed to look in the root-cause-capa skill? One word, like "tooling"?**

No. The root-cause-capa skill in the Claude for Manufacturing plugin tells Claude to state each candidate cause as a chain of steps, each step carrying its own evidence, rather than as a label. Its illustrative example, titled "material hardness above nominal," reads:

`LOT-77219 hardness 232 HB against 187–217 HB required` → `tool wear accelerated across the run` → `true position drifted out at OP30`

The skill gives two reasons. A chain can be tested at each link, and a link with no evidence behind it shows where the reasoning is actually weak. A one-word cause hides that weak point, while a chain exposes it.